How often does a developer approve what Claude Code proposes? The Claude API's beta usage report (`GET /v1/organizations/usage_report/claude_code`) answers with a pair of counts for every tool type listed in a record. A value of `"edit_tool": {"accepted": 25, "rejected": 3}` says the user took 25 proposals from that tool and turned down 3, while `"write_tool": {"accepted": 8, "rejected": 0}` shows no rejections. These pairs are the `accepted` and `rejected` members under `tool_actions`.